**Archive Session Thread response object**

Archive Session Thread, in the Claude API's Managed Agents beta, answers a successful call with HTTP 200 and the complete session thread object, marked `"type": "session_thread"`. A session thread is an execution thread within a session. The object contains `id`, `agent`, `archived_at`, `created_at`, `parent_thread_id`, `session_id`, `stats`, `status`, `updated_at`, `usage` and `workflow_run_id`. Of these, `archived_at` records when the thread was archived and is null if it is not archived, while `parent_thread_id` is null for the primary thread.